Tunde builds branded name banners for a live-events agency, drawn over a presenter's video in Zoom. Sometimes the banner appears and sometimes it does not, although the code is identical on every run.

His app uses camera mode, the Zoom Apps feature for virtual camera overlays. The zoom-apps-sdk skill, part of the partner-built Zoom plugin in anthropics/knowledge-work-plugins, describes a race condition there, meaning a failure that depends on timing. Camera mode uses CEF, and CEF takes time to initialize. A call to `drawImage` or `drawWebView` may fail if it arrives too early.

The skill's fix is to implement a retry with exponential backoff. When a draw call fails, Tunde's code waits briefly and tries again, multiplying the wait after each further failure, which gives CEF time to finish starting.